**I'm new to the html-plan plugin. I assume its page puts a written summary at the top and then dumps the whole plan underneath?**

That isn't how it is organized. A page made by html-plan, the community plugin that presents a plan as one HTML page, is a tree of claims. At the top is a Title, and beneath it are three levels, numbered 1, 2 and 3. Each tier answers its own question: "What is this?" for the Title, then "What can someone now do or see?", "How does that work?" and "Where?" for the numbered levels.

The summary is the tree itself. In the README's words, "Closed, the tree is the summary." You then open it one level at a time to reach more detail.